**Which settings must an Organization Owner turn on for the Prior Auth Review skill?**

*I own our Claude Enterprise org and I've got the prior auth zip edited and ready. Anything to switch on before I upload? I assumed enabling skills was enough.*

Skills is one of two switches; code execution has to be on as well. As an Organization Owner on a Claude Team or Enterprise plan, open Organization settings, search for "Skills", and click the first result. Check there that the switch for skills and the switch for code execution are both turned on. With that done, you can go to your organization's skills and plugins, select the add button at the top, and upload the Prior Auth Review sample skill's zip file.